**Claude Code is counting down to my usage limit reset. I upgraded my plan in the browser, but it's still waiting. How do I make it notice?**

Claude Code doesn't recheck after an upgrade or purchase you make in a browser on your own. During the wait (automatic continue, v2.1.234 or later, claude.ai subscriptions), three actions trigger a check for available usage:

* completing the addition of usage credits through `/usage-credits`
* signing back in after `/upgrade`
* changing models with `/model`

If the check finds usage available, the task resumes immediately, without holding for the reset time. One exception: with `opusplan`, or any other model setting that runs plan mode on a different model, Claude Code waits for the reset instead.